**Q: Say I hand the S&P Global tear-sheet skill a few comparable companies for an equity research tear sheet. How do they show up? And what happens if I don't give it any?**

Peer context goes into the Valuation Snapshot, the table of multiples on the Equity Research Tear Sheet. The skill, from the S&P Global plugin in anthropics/financial-services, covers three cases.

If you provide comps (comparable companies), Claude adds a column for each one, or a "Peer Median" column when there are 3+ comps. If you provide none but the data tools return peer data, it includes a Peer Median column. With neither user comps nor peer data from the tools, the table shows only the company's own multiples.